**Everything in our repo is pytest. Does the eval runner have to be separate?**

*We test with pytest and nothing else. Would an eval for our Claude feature need its own standalone tool?*

Write it as a pytest test. The runner can be a script, a test file or whatever fits the repo, and it should stay simple and follow the codebase's idiom. A team with a `scripts/` directory full of Click CLIs would make it another Click CLI for the same reason.

In any form, it does five jobs:

1. Load the inputs.
2. Run the app against each one.
3. Grade each output.
4. Write per-case results to disk.
5. Print a summary line with the headline score and a confidence interval.